One API call was blocked, and a startup founder's agent is unsure exactly which path it will need next. Opening things up generously would seem to save a round trip. NVIDIA OpenShell's policy advisor guide, whose v0.1.2 text ships in anthropics/claude-quickstarts, sets the goal as the smallest policy proposal that allows the current task, and its norms rule out the generous fixes:

- The agent does not propose wildcard hosts such as `**` or `*.com`.
- It does not propose `access: full` to fix a single denied REST request.
- It keeps query strings, tokens, credentials and secret values out of paths.

When the agent is uncertain, it explains that uncertainty in the proposal's `intent_summary` field instead of widening the rule. The developer then approves or rejects the proposal.